**Printing only the text of Claude's reply**

Showing a chat user just Claude's words takes two `isinstance` checks in the Python Agent SDK. The outer one selects `AssistantMessage` objects, and the inner one selects `TextBlock` items from `message.content`, whose `text` attribute is printed. The messages come from a `ClaudeSDKClient` once `query()` has sent the user's input, through its `receive_response()` method.

```python
async def ask(client, user_input):
    await client.query(user_input)
    async for message in client.receive_response():
        if isinstance(message, AssistantMessage):
            for block in message.content:
                if isinstance(block, TextBlock):
                    print(block.text, end="")
    print()
```